A touring folk musician named Declan has followers scattered across many networks, and before each show he logs in to one app after another to announce the date. He wants to know whether a single tool reaches all the places where his audience is. The Claude marketplace listing for the Hermoso Social Scheduler plugin names ten of them: Facebook, Instagram, Threads, X, LinkedIn, Pinterest, Bluesky, Telegram, YouTube and TikTok.

The plugin publishes and schedules a user's own posts to that user's own connected accounts on these services. Declan can compare the list with the accounts that he holds. If his fans are on Instagram, Bluesky, Telegram and YouTube, all four are named, so with those accounts connected he can publish an announcement or schedule it for later.